A legal-research startup launched publicly last week, yet an early tester complains of still being held to $50 a month, while a customer who joined yesterday has no limit at all.

The two linked under different rules. Once a Linked billing app in the Claude Platform OAuth beta is live, the spend cap (the monthly ceiling on what the developer can bill a customer) becomes optional on the approval page. The amount field opens blank, **Continue without a limit** is available, the cap can be removed in the Claude Console, and it has no practical maximum.

Going live doesn't reset earlier choices, though. A cap that a customer saved while the app was in testing remains in force. The tester's organization can now raise it or remove it, so the developer should point them to that setting in the Console.